Managing tabs, navigating, reading the content of pages and automating the browser are four things that Claude can do in Google Chrome through an extension offered in the Claude plugin marketplace. Chrome's tabs, its windows and its navigation all come under Claude's control with this extension, which is listed under the name Control Chrome.